**Why does the same document seem to use more tokens on newer Claude models than on the one I used before?**

The tokenizer changed. Claude Opus 4.7 introduced the current tokenizer, on which 1M tokens corresponds to roughly 555k words, or about 2.5M Unicode characters. Models that came before it fit about 750k words into 1M tokens, so identical text generally takes more tokens on the current tokenizer.

By those ratios, a 300k-word collection is around 400k tokens on a model from before Claude Opus 4.7 and around 540k tokens on the current tokenizer. These figures are approximations. When you size input for a 1M-token context window such as the one on Claude Fable 5.1, estimate with 555k words.